**Q: What prompted Anthropic to write "Extending Claude's capabilities with skills and MCP servers"?**

Customer questions prompted it. The article, dated December 19, 2025, says that since Skills launched, two of the biggest questions Anthropic had heard from customers were: "How do skills and MCP work together? When should I use one versus the other?" MCP is the Model Context Protocol, which connects Claude to third-party tools, and skills teach Claude how to use those tools well. The article sets out to explain the relationship between the two, to show how they can be combined into agents that follow a team's workflows and produce consistent outputs, and to walk through real-world examples of the pairing.